**`GET /v1/compliance/organizations`**

This Claude Compliance API endpoint, named List organizations, returns every organization that the Compliance Access Key covers. The key needs the `read:compliance_org_data` scope.

```bash
curl --fail-with-body -sS \
  "https://api.anthropic.com/v1/compliance/organizations" \
  -H "x-api-key: $ANTHROPIC_COMPLIANCE_ACCESS_KEY" \
  -H "anthropic-version: 2026-10-21"
```

Records arrive in a `data` array sorted by `created_at` ascending. Each one has `uuid`, `name`, `created_at`, and `organization_type`. Beside the array are `has_more` and `next_page`, which drive pagination.